**Worked example: why the pricier model was cheaper for Doppel**

Doppel is a platform that stops phishing and other social engineering attacks. Its investigation agent pivots, meaning that it takes something unique to a threat actor, such as a phone number, a phishing kit or a dedicated server, and uses it to find related sites. From October 5 to 14, 2026, Doppel ran a deep-pivoting test in which Claude Opus and Claude Sonnet worked the same stream of alerts.

*Step 1: cost per run.* An Opus run cost about twice what a Sonnet run cost. On this figure alone, Sonnet looks cheaper.

*Step 2: output per run.* An Opus run found about three times as many distinct domains.

*Step 3: divide.* Call the cost of a Sonnet run one unit and its yield one batch of domains. Opus then spends about two units for about three batches, or roughly two thirds of a unit per batch. These inputs are rounded, and the figure that Doppel reported is about 30% less per domain found by Opus.

*Step 4: choose the metric.* The more capable model was cheaper per result, which is why Doppel judges models on cost per task completed and not on cost per token.

Model choice also varies by task in Doppel's own engineering. According to Anthropic's case study of the company, its engineers code with agents daily, and many use Claude Fable for planning and Claude Opus for execution.

Doppel's Head of Applied Cyber described the attitude to measurement this way: "We've learned it's important to invest in how much we measure performance as much as the agent itself."